**Q: Setup checklist for Claude Academy's "Build financial models" use case?**

Three connections have to be enabled: S&P Global, Daloopa and Box. They are the required context for that use case, because together they give Claude access to your financial research stack. You enable them as connectors, the links between Claude and outside tools, and the connector library in Claude's settings is where you browse for tools from trusted financial partners. Web Search is listed separately as optional context, so it isn't part of the required set. Turning it on lets Claude add current market context and historical scenario precedents to the analysis.